# Worked Example: Refactoring `tools/call` Under SEP-1319

This example follows one Model Context Protocol (MCP) method, `tools/call`, through the change made by SEP-1319, a proposal created on 2025-08-08. The definitions are TypeScript interfaces.

**The rule being applied.** Any data structure that an RPC method uses as its parameters (`params`) or its result (`result`) should be a standalone, named schema. The method definition then holds a reference to that schema.

**Starting point.** In the inline style that SEP-1319 replaces, the method definition spelled out the whole structure of its parameters:

```ts
export interface CallToolRequest extends Request {
  method: "tools/call";
  params: {
    name: string;
    arguments?: { [key: string]: unknown };
  };
}
```

**Step 1: lift the payload out.** The two fields move into a top-level schema with its own name, which extends `RequestParams`:

```ts
export interface CallToolRequestParams extends RequestParams {
  name: string;
  arguments?: { [key: string]: unknown };
}
```

**Step 2: point the method at it.** The method definition shrinks to the method name and a reference:

```ts
export interface CallToolRequest extends Request {
  method: "tools/call";
  params: CallToolRequestParams;
}
```

**Checking the result.** Both versions describe a request whose `method` is `"tools/call"` and whose `params` hold a required string `name` and an optional `arguments` object. Only the place where those fields are declared has moved. This is intentional: SEP-1319 refactors the specification document and leaves the on-the-wire format alone, so the resulting JSON payloads are identical. The change is fully backward-compatible, and MCP clients and servers that were already compliant need no modification.